While writing an internal runbook, a hotel chain's engineer summarizes Claude's network rules in Slack as "the narrowest match decides everything." A colleague asks whether that is always true.

It needs three footnotes. In Claude Tag (API in beta, Claude Enterprise organizations only), Agent Proxy in an Anthropic-hosted environment checks Bundles attached to the channel, then the workspace, Slack defaults and wider scopes, stopping at the first matching domain entry or credential. The exceptions:

- A request let through by an allow entry usually still picks up a matching credential from a wider level.
- Entries whose `read_only` field is `true` may have their own priority, which the API doesn't show.
- A channel with channel-only access can't draw on credentials from its workspace or any wider level.

The runbook should list all three and direct readers to look for `read_only` entries in `GET /domains` results.